Capping replies at under 40 words late in a Claude Opus 5 conversation does not have to cost the prompt cache. Resend the core system prompt with exactly the same bytes, replay the prior turns (abbreviated `...history` here), and place the new rule after the newest user message:

```json
"system": [{"type": "text", "text": "<stable core>", "cache_control": {"type": "ephemeral"}}],
"messages": [
  ...history,
  {"role": "user", "content": "..."},
  {"role": "system", "content": "Terse mode enabled - keep responses under 40 words."}
]
```

The final entry is a Claude API mid-conversation system message. It needs platform support as well as a supporting model, and Claude Sonnet 5 does not have it.